**Authorization servers format scopes differently**

Tokens sent to a Model Context Protocol (MCP) server don't all carry scopes the same way. One authorization server puts them in a claim such as `scp`, another uses an array where a string was expected, and another writes a shorter name than the one clients request. Adapt the server code that reads the claim, and expand short names to full names there. Otherwise the server may not find its required scope (`mcp:tools` in the MCP authorization guide's examples) and answer every token with a `403` and the error `insufficient_scope`.